A consultancy's finance analyst keeps a spreadsheet in which engineers note which client engagement their Claude Code work belonged to. The entries arrive late and incomplete, and she wants the organization's usage reports to show the grouping directly.

Claude Code has a setting for this, `attributionProject`. When an engineer sets it, the organization's usage reports group that person's Claude Code usage under a claude.ai Project. With a Project per engagement, each engineer names the relevant one:

```json
{
  "attributionProject": "4b1d7e2a-9c3f-4e8a-b6d1-2f5a7c9e0b13"
}
```

Three prerequisites apply. Claude Code must be v2.1.305 or later. The organization needs a Claude Enterprise plan to report usage by Project, and it must also be eligible for Project tags. Beyond those, the Project is sent to Anthropic only from qualifying sessions, which among other conditions means a claude.ai sign-in and the Anthropic API provider itself.